Saying nothing is the intended outcome for most messages in most Slack channels where Claude is present. Anthropic holds that an agent that annoys people is worse than one that is unhelpful, so it designed Claude to contribute only when doing so is useful. This principle governs Claude Tag, the product that lets Claude work alongside a team in Slack, as Anthropic explained on August 13, 2026.